**Auto-join patterns while Claude Tag is off**

An auto-join pattern in Claude Tag makes Claude join a public Slack channel whose name matches when the channel is created or renamed. It doesn't do so while the channel's workspace follows the off state on the **Slack** page, as it does after an admin limits Claude to chosen channels. To add such a channel later, invite Claude to it in Slack, then turn on **Enable Claude Tag in this channel** at the top of the **General** tab on the channel's page.